`container=container_id` is the argument that ties a continuation request to the container of a paused Claude turn. In the Anthropic Python SDK, read the ID from a Messages API response whose `stop_reason` is `pause_turn` (the server-tool loop hit its iteration limit), then pass it on the next call. The turn keeps its earlier files only this way. Leave the ID out and the next request starts a new container, so those files are lost.

```python
if response.container:
    container_id = response.container.id

response = client.messages.create(
    model="claude-opus-5-6",
    max_tokens=4096,
    messages=messages,
    tools=tools,
    container=container_id,
)
```